New hires at a trivia-game company read an onboarding wiki, and one line in it claims that nothing about remote tool calls is kept on Anthropic's side because "the question bank lives on our own server." A developer refreshing the wiki wants the line to be accurate.

The game reaches its question bank through the MCP connector, the beta feature that connects the Messages API to remote Model Context Protocol (MCP) servers through `mcp_servers`. Zero data retention (ZDR) arrangements do not cover this feature. Data exchanged with MCP servers is retained under Anthropic's standard data retention policy, and that data includes two things: the tool definitions and the execution results. The corrected wiki entry should say that both the definition of the question-lookup tool and the questions it returns fall under the standard policy, whoever hosts the server.